An agent in the self-hosted Docker sandbox of the MongoDB Atlas cookbook for Claude Managed Agents can query a collection from its `bash` tool with `pymongo`:

```sh
python3 -c 'import os; from pymongo import MongoClient; \
c = MongoClient(os.environ["MONGO_URI"]); \
print(list(c["mydb"]["mycoll"].find({}, {"_id": 0}).limit(5)))'
```

For this to work, the connection string must reach the container. It travels from the host poller through `on-work.sh`, provided it was exported on the host ahead of `./start.sh` as the optional variable `MONGO_URI`.